A software architect at an energy utility distrusts scanners whose idea of what matters is hidden from her. Before adopting one, she asks whether she can see and correct the assumptions behind what it reports.

Claude Security lets her do both. It generates a threat model from a project's code, and her team can review and edit it. Subsequent scans use those threat models to decide what is worth flagging, so an edit made by the team shapes later results. The threat model is also the yardstick for each finding's severity rating. Anthropic described this in its October 21, 2026 announcement of the new Claude Security, which is available in public beta for Claude Enterprise customers.